A clean PHPStan run does not prove that message-building code survived the upgrade to the Claude API PHP SDK for API version `2026-10-21`. The static analyzer stays silent about the `UnhandledMatchError` that PHP throws when content is passed ahead of the role. With list content, or an enum case as the role, the same mistake produces a `TypeError`. The cause is `MessageParam::with()`, whose first parameter is now `role`. Reverse the two positional arguments, or switch to the role's class and drop the role:

```php
// Old order, now fails
MessageParam::with('Hello, Claude', 'user');

// Fixed
UserMessageParam::with('Hello, Claude');
```